Five million input tokens and half a million output tokens come to $60 at $8 and $40 per million: $40 for input plus $20 for output. Run as batch requests, the same volume costs $30, since the discount is 50% on both sides. Those base prices belong to Claude Mythos 5.2, available to verified organizations, and the discount comes from the Batch API.